# Code review: a misplaced `strict` flag in a Python tool definition

A pull request aims to enable strict tool use, the Claude API feature that makes Claude's tool inputs follow a tool's JSON Schema. The submitted definition reads:

```python
tool = {
    "name": "get_weather",
    "description": "Get the current weather in a given location",
    "input_schema": {
        "strict": True,
        "type": "object",
        "properties": {"location": {"type": "string"}},
        "required": ["location"],
    },
}
```

**Comment 1: move the flag.** `strict` belongs to the tool definition as a top-level property, a sibling of `name`, `description` and `input_schema`. This draft nests it inside the schema, which is not where strict mode is enabled.

**Comment 2: why it matters here.** Our handler needs `location` as a string. With strict mode off, Claude might omit a required field or send an incompatible type, the way `"2"` can appear in place of `2`. The handler would then fail at runtime.

**Comment 3: suggested version.** This one also adds the optional `unit` enum and `"additionalProperties": False`:

```python
client = anthropic.Anthropic()

response = client.messages.create(
    model="claude-opus-5-6",
    max_tokens=1024,
    messages=[{"role": "user", "content": "What's the weather like in San Francisco?"}],
    tools=[
        {
            "name": "get_weather",
            "description": "Get the current weather in a given location",
            "strict": True,
            "input_schema": {
                "type": "object",
                "properties": {
                    "location": {"type": "string"},
                    "unit": {"type": "string", "enum": ["celsius", "fahrenheit"]},
                },
                "required": ["location"],
                "additionalProperties": False,
            },
        }
    ],
)
```

**Comment 4: where the handler should look.** The validated arguments sit in the tool use block at `response.content[x].input`. A block for this request looks like `{"type": "tool_use", "name": "get_weather", "input": {"location": "San Francisco, CA"}}`, so the handler should take its arguments from that `input` object.